**Q: Which zod patterns should I avoid in tool input schemas for the healthcare documents server, and what do I write instead?**

The contracts `verify` skill in anthropics/healthcare names two zod idioms that silently emit draft-07 JSON Schema, while the server's tool schemas must be draft 2020-12.

The first is `z.tuple([...])`, which produces array-form `items`. Replace it with a fixed-length array:

```js
z.array().length(n)
```

The second is `z.union([...])` or `.nullish()` applied to primitives, which produces `type: [...]`. Use `.optional()` or a single type instead. Neither idiom causes a server error. The API validates schemas when an agent spawns, so the failure arrives then as "agent terminated early: input_schema is invalid".